A remote MCP server that shows as a failed connection in Claude Code, typically after answering `401`, may have been sent a header containing only `Bearer ` and no token. This happens even when the token variable is set in your environment, if the header references a credential that Claude Code declines to expand toward remote servers. One header value that produces exactly this result is `Bearer ${ANTHROPIC_AUTH_TOKEN}`, since Claude Code treats `ANTHROPIC_AUTH_TOKEN` as empty in remote `headers`.